Amara is filling in the header of her Model Context Protocol (MCP) proposal after the Transports Working Group agreed to back it. She had typed only the group's name and is unsure whether a person should appear there.

A person should. In a Specification Enhancement Proposal (SEP), the `Sponsor` header names the Maintainer or Core Maintainer who acts on the sponsoring group's behalf, in this form:

```
Name (@handle), on behalf of the Transports Working Group
```

For a working group, a qualified WG Lead (working group lead) may fill this role. When the Core Maintainers sponsor a SEP instead, the Core Maintainer they designated fills it, and the header reads:

```
Name (@handle), on behalf of the Core Maintainers
```

The named person is called the sponsor and is responsible for the SEP's status and labels.